# Worked example: reaching a local Claude Code session from a phone

Priya, on a Max plan, leaves Claude Code running on her laptop and wants to keep working with it from her phone. Two features reach a local session.

With **Remote Control**, she drives the session herself from claude.ai or the Claude mobile app, which suits steering work that is already in progress.

With a **channel**, a research preview feature, an MCP server forwards messages from a non-Claude source into the running session. As a chat bridge, it lets her ask a question in Telegram, Discord or iMessage and read the answer in that same chat, while the work happens on her laptop against her real files.

Priya wants replies in Telegram, so she picks the channel. The plugin requires Bun. She creates a bot with BotFather, then enters these at the Claude Code prompt:

```
/plugin install telegram@claude-plugins-official
/telegram:configure <token>
```

She opts the channel in for the session with `--channels`, messages her bot, receives a pairing code and adds herself to the sender allowlist:

```
/telegram:access pair <code>
```

Her terminal now shows each inbound message, the tool call and a confirmation such as "sent". The reply text appears only in Telegram.

She leaves the session open, since channel events arrive only while it runs. Channels also require claude.ai or Console API key authentication and feature-flag fetching turned on, and they are not available on Amazon Bedrock, Google Cloud's Agent Platform or Microsoft Foundry. A Team or Enterprise organization would have to enable them first.